`2001:db8::/32` sits right at the IPv6 limit, as no range broader than `/32` is allowed. For IPv4 the limit is `/8`, so a block like `203.0.113.0/24` fits well within it. One machine can be listed by its address alone, as in `203.0.113.5`. These CIDR ranges and single addresses are the valid entries for the IP allowlist, which Claude Platform and Claude Enterprise organizations can use in beta.